Volunteers testing a podcast-recording app on Windows can see one another, but nobody hears a thing after they join. The hobbyist who wrote it suspects the microphones.

The Zoom plugin's Zoom Video SDK Windows troubleshooting guide, in Anthropic's knowledge-work-plugins repository, gives a different cause for having no audio after joining: audio is not connected. Its fix has two parts. During the join, leave automatic connection off:

```cpp
context.audioOption.connect = false;  // Connect in callback
```

Then start audio inside `onSessionJoin`, the callback that runs on joining the session:

```cpp
void onSessionJoin() override {
    sdk->getAudioHelper()->startAudio();
}
```

The two parts work as a pair. Setting `audioOption.connect` to `false` defers the connection, and the call to `startAudio()` in the callback makes it.